Oluwaseun writes skills for his accounting firm's Claude Code users, each with a description of what the skill is for. He had been squeezing those descriptions into about two sentences, cutting useful detail about invoice formats so that nothing would be chopped off.

He had been working against the listing cap, the number of characters of a skill description that Claude Code includes when it lists skills. Claude Code 2.1.105 (April 13, 2026) raised that cap from 250 to 1,536 characters. With the higher limit, Oluwaseun could restore the detail he had removed.

A limit still existed, and a description that went beyond it was truncated. The same release added a startup warning that appeared when skill descriptions were truncated, so he could launch Claude Code after an edit and see whether any description had run too long.